Two PHP sites belong to the same community college. The course-catalog helper reaches Claude through Microsoft Foundry, and the library chat uses the Claude API. The college's developer wants both to try another model automatically after a declined request.

The client-side refusal fallback middleware (beta), `RefusalFallbackMiddleware` in PHP, retries refusals, but only for Create a Message calls made through the SDK's beta namespace. Streaming and non-streaming calls both qualify, and any other call passes through untouched. The library chat is covered once its calls use that namespace.

The catalog helper can't be covered this way. PHP's client for Microsoft Foundry has no beta namespace, and neither does PHP's client for Amazon Bedrock (`bedrock-mantle`). With those two clients, the developer checks for `stop_reason: "refusal"` in application code and writes the retry by hand.